Designs and decks from the Design and Slides beta can disappear along with the conversation that produced them in Claude Desktop for Claude for Government. From version 20.3155.0 onward, those that the user also changed in a different conversation are spared. The sign that deletion will reach them is a confirmation that mentions artifacts or carries the title **Delete chat**. When the confirmation shows neither, the designs and decks remain on the **Artifacts** page, which is why it should be read before confirming.